**Q: If Claude's beta Models API says `web_search` is supported for a model, that means every version of the web search tool works with it, right?**

No. The `web_search` entry is true when the model supports at least one version of the web search tool, and that does not necessarily cover every version. The `code_execution` entry follows the same rule for the code execution tool.

Both entries belong to the `BetaServerToolsCapability` object, which reports web search and code execution support with one entry per tool, plus an overall `supported` boolean. Each entry is a `BetaCapabilitySupport` object holding a single `supported` boolean. A true value on either entry does not tell you that the particular tool version you plan to use is among the supported ones.